**How do I print every Claude model ID available to me from C#?**

Use the Models API on `AnthropicClient` in the Anthropic C# SDK. `client.Models.List()` returns a page object, and calling `Paginate()` on that page gives you an async sequence of every result, which you consume with `await foreach`:

```csharp
using Anthropic;

var client = new AnthropicClient();
var page = await client.Models.List();
await foreach (var m in page.Paginate()) { Console.WriteLine(m.ID); }
```

Two details matter when typing this out. The `List()` call is awaited first to get the page, and the loop needs `await foreach` over `page.Paginate()`. Each item exposes its identifier as `ID`, with both letters capitalized.